**If I edit a redirect URI on our live Linked billing app, will new customers get locked out while Anthropic re-reviews it? I remember that happening to someone else's app.**

Not if your organization has invoiced billing, where Anthropic invoices it for API usage. In that case the edit saves when you click **Save changes** in the Claude Console, and nothing follows: no domain check, no confirmation, no review. A logo change saves at the moment you upload or remove the logo.

What you remember applies to other organizations. For them, changing a redirect URI sends the app to review, and **Who can link** returns to **Test users only** until Anthropic approves.

Since no confirmation step appears for invoiced organizations, check the value before saving. Linked billing is in beta on Claude Platform.